Elena's finance director asks why she wants to test more items this year for a control that failed last year. She needs reasons she can put in writing.

The audit-support skill in Anthropic's finance plugin, part of the knowledge-work-plugins repository, lists five factors that increase the sample size for a SOX control test. They are higher inherent risk in the account or process; the control being the sole control addressing a significant risk, with no redundancy; a control deficiency identified in a prior period; a new control that was not tested in prior periods; and external auditor reliance on management's testing.

Last year's failure matches the third factor directly. Elena can check the other four too, for instance whether any second control covers the same risk and whether the external auditors plan to rely on her results.